**Q: My reading is that the private nuisance template in Anthropic's claude-for-legal claim-chart skill covers negligent conduct, not only intentional conduct. Am I reading that correctly?**

Yes. The causation element in that template refers to the defendant's conduct, "intentional or negligent." The claim-chart skill, in the litigation-legal plugin, draws its private nuisance baseline from Restatement (Second) of Torts § 821D and lists four elements:

1. The plaintiff has an interest in the use and enjoyment of land.
2. There is substantial and unreasonable interference with that use and enjoyment.
3. The defendant's intentional or negligent conduct caused the interference.
4. Damages.

Like every entry in the library, this list is a baseline. The pattern jury instruction or statute that governs in the relevant jurisdiction controls if it differs.